The "Meeting SDK Web Client View 5-Minute Preflight Runbook" is a file named RUNBOOK.md in the Zoom plugin, a Claude plugin for planning, building and debugging Zoom integrations. The plugin sits under `partner-built/zoom-plugin` in Anthropic's knowledge-work-plugins GitHub repository, and the runbook's full path is `partner-built/zoom-plugin/skills/meeting-sdk/web/client-view/RUNBOOK.md`. Its opening instruction is "Use this before deep debugging." It is written for integrations that embed Zoom meetings through the Meeting SDK's Web Client View.